**Do I need to loop over every user to export all chats?**

*My plan for our Claude Enterprise export: list the users, then call the Compliance API chat list once per user, nightly. Is there a better pattern?*

Yes: skip the user enumeration. `GET /v1/compliance/apps/chats` is organization-wide by default, so leaving off `user_ids[]` includes every chat your Compliance Access Key covers. Add `order_by=updated_at` to sort by last update time.

That pairing is the recommended way both to export chats and to keep the export current. A single paginated loop picks up new chats, chats that received new messages, and chats deleted in claude.ai, for all users. Listing organization-wide has no prerequisite such as fetching user IDs first.